**Should I rewrite the system prompt to toggle orchestration mode in my Claude API agent?**

*My plan was to swap in a different `system` string whenever the user turns multiagent fan-out on or off. Any downside?*

Leave that string alone. The orchestration mode pattern, where a session-level switch makes parallel subagent work the default, keeps the top-level `system` field identical for the entire session and announces each change through a mid-conversation system message: one to enter the mode, occasional refreshers, and one to exit. Since `system` is never edited, the cached prefix of your prompt remains intact across every toggle.

Check one prerequisite before building on this. The pattern relies on mid-conversation system messages, so the model and platform you use must be among those that support them.